Federation issuers, service accounts and federation rules are the Anthropic-side resources of Workload Identity Federation (WIF), and a Kubernetes workload that calls the Claude API through WIF needs one of each. The issuer registers the cluster's issuer URL and its key source, while the rule matches the pod's token and targets the service account. Whoever performs the setup must be allowed to create all three kinds of resource in the Claude Console for their Anthropic organization.